# One path, two methods: reading and writing `/v1/organizations/plugins`

In the Plugins API, the path `/v1/organizations/plugins` serves two jobs. `GET` takes inventory, and `POST` publishes a new plugin. Both require an Enterprise Admin API key and a Claude Enterprise organization, which rules out Claude Console organizations and organizations with HIPAA readiness enabled.

| | `GET` | `POST` |
| --- | --- | --- |
| Scope | `read:plugins` | `write:plugins` |
| Result | Plugins ordered by `created_at`, newest first | A new plugin and its first version |
| Ownership covered | Organization marketplaces and members' personal marketplaces | Organization-owned only |
| Python SDK method | `client.organization.plugins.list` | `client.organization.plugins.create` |

Reading is broader than writing. A listing includes the plugins that members keep in their own marketplaces, and a Python loop over `client.organization.plugins.list(owner_type="organization", limit=20)` keeps requesting pages until the results end. Creation cannot target a personal marketplace at all, and an attempt returns `403`.

A successful `POST` does two things at once: it creates the plugin and stores version one, which becomes the served version, the one that members receive. The uploaded content has to meet the upload requirements.

The name `marketplace_id` appears in both calls, with different strictness. As a list filter, an ID that matches nothing in the organization yields an empty page. As a create field, an ID that is not one of the organization's marketplaces yields `404`, and the fix is to take the ID from `GET /v1/organizations/plugin_marketplaces`. The field is optional on create. Left out, it defaults to the library marketplace, which comes into being on first use. Supplied, it must identify an organization-owned `manual` marketplace. One that is synchronized from Git or already holds 1,000 plugins answers `400`, leaving two routes: upload to a different `manual` marketplace, or change the repository.